**Where's the switch for Claude Security? And who can flip it?**

It's in Organization settings > Claude Security, at claude.ai/admin-settings/claude-security. The person who enables it must be an owner, and that owner's own seat must include Claude Code, so being an owner isn't sufficient by itself. Claude Security is the vulnerability-scanning capability built into Claude, available in beta on Enterprise plans. Besides the owner turning it on, each person who uses it needs a seat that includes Claude Code, and seat-based Enterprise plans must have usage credits turned on.